.NET Standard 2.0 is the minimum for calling the Claude API through Anthropic's official C# library, and anything later qualifies too. Developers who work with the `IChatClient` interface will find that the library integrates with it. The library meeting these descriptions is the Anthropic C# SDK, built for .NET applications written in C# and installed from NuGet as `Anthropic` at version 10 or later.